**Q: I assumed Claude for M365 keeps my chats until I delete them. Why are my oldest Excel conversations gone?**

Chat history has a cap. Claude for M365 saves conversations on your device in two stores, `claude-chat-history` and `claude-chat-history-second`. Each one keeps the 50 most recent conversations per user, per organization, per Office app, and the add-in deletes older conversations automatically.

Because the limit is counted per app, your Excel conversations don't use up the allowance for Word, PowerPoint, or Outlook. Anthropic does not back up this local data. You can also delete saved conversations yourself at any time from the add-in's settings.